**My Managed Agents environment uses limited networking, but the agent has to reach api.example.com. Is there an allowlist?**

Yes. In a Claude Managed Agents cloud environment whose networking is `"type": "limited"`, the allowlist is an array called `allowed_hosts`. It goes inside `config.networking`, next to `allow_package_managers` and `allow_mcp_servers`, and not at the top level of the body. With curl, under the `managed-agents-2026-04-01` beta:

```bash
curl -X POST https://api.anthropic.com/v1/environments \
  -H "Content-Type: application/json" \
  -H "x-api-key: $ANTHROPIC_API_KEY" \
  -H "anthropic-version: 2026-10-21" \
  -H "anthropic-beta: managed-agents-2026-04-01" \
  -d '{
    "name": "restricted-env",
    "config": {
      "type": "cloud",
      "networking": {
        "type": "limited",
        "allow_package_managers": true,
        "allow_mcp_servers": true,
        "allowed_hosts": ["api.example.com"]
      }
    }
  }'
```

The networking type remains `"limited"`, and the array names the specific hosts that you want to allow.